# Interview question with a model answer: streaming from Claude in Java

**Question.** "Your Java backend calls the Claude API through the Anthropic Java SDK. Users want to watch the answer appear, and the backend must also store the finished reply. Describe your approach."

**A strong answer** covers four points.

*The method.* Call `messages().createStreaming(params)`. The response then arrives as a series of chunks, each a `RawMessageStreamEvent`, and the code can process one chunk as soon as it comes in, without holding out for the full response.

*The synchronous return type.* On a synchronous client the call returns `com.anthropic.core.http.StreamResponse<RawMessageStreamEvent>`. Open it in try-with-resources and read it through `stream()`:

```java
try (StreamResponse<RawMessageStreamEvent> streamResponse = client.messages().createStreaming(params)) {
    streamResponse.stream().forEach(chunk -> {
        IO.println(chunk);
    });
}
```

`IO.println` is JDK 25 style; on earlier JDKs back to Java 8, write `System.out.println`.

*The asynchronous return type.* `client.async().messages().createStreaming(params)` returns `com.anthropic.core.http.AsyncStreamResponse`. Here the consumer calls `subscribe()`, passing a lambda that takes each chunk, an `AsyncStreamResponse.Handler`, or a lambda together with an `Executor`.

*The stored reply.* One streaming request serves both needs. `MessageAccumulator`, from `com.anthropic.helpers`, records the events while the application processes them and assembles a `Message` similar to what the non-streaming API would have returned. The live display consumes the chunks, and the database receives the accumulated `Message`.

**A likely follow-up** is "Which type tells you that a snippet is synchronous?" The answer is `StreamResponse`, with its `stream()` call; `AsyncStreamResponse` and `subscribe()` mark the asynchronous client.